**Does either way of wiring Claude ticket routing into a helpdesk come without a downside?**

No, each has one. Push-based integration, in which the support ticket system sends webhook events to your routing service, requires you to expose a public endpoint. Pull-based integration, in which your code fetches the latest tickets on a schedule, depends on getting the frequency right: it might make unnecessary calls to the ticket system when pulls are too frequent, and it might be overly slow when they are too sparse. In return, push is more web-scalable and pull is easier to implement. Pick the drawback you can live with, within what your ticketing system's APIs allow.